**The repo-settings guard on Claude Code self-hosted runners**

The repo-settings guard scans each repository's committed settings for three kinds of violation:

* A grant resolving outside the session's own workspace: an `additionalDirectories` entry, an `Edit`, `Write`, or `NotebookEdit` rule in `permissions.allow`, or a `sandbox.filesystem.allowWrite` or `allowRead` entry
* A non-empty `env` block
* An operator-posture override such as `sandbox.enabled: false`

Other repository configuration, including hooks, `.mcp.json`, and Bash rules, isn't covered. The guard belongs to self-hosted environments, in public beta on Team and Enterprise plans.